**I fixed a bug in my Claude Code plugin, which I publish from my own marketplace repo. What do I do so people get the fix?**

If your `plugin.json` sets `version`, increment that value and push. A marketplace is the `.claude-plugin/marketplace.json` catalog that lists your plugin. Users receive the new version in one of two ways. They can ask for it from their shell:

```bash
claude plugin update deploy-helper@your-marketplace
```

Or they can have auto-update on, a per-marketplace setting on the user's side that is off by default for your own marketplace.

Don't skip the increment. If `version` is set and you push commits without changing it, users who added your marketplace from its repository keep the old copy.